Who decides the moment a Claude conversation gets summarized? With one Claude API beta feature, your own code does. Every finished turn is an opportunity: work out the likely size of the upcoming request, hold it against a threshold of your choosing, and ask for a summary once it's exceeded. The threshold should sit under the model's context window, because the conversation must still fit when you send it for summarizing. This application-driven approach is on-demand compaction, enabled by the beta header `compact-2026-09-04`.